**Q: I assumed the foundation step stops at Section 6 because of output length. Is that the reason, and how does the rest get written?**

Yes, that is the stated reason. The Protocol Foundation subskill of the clinical-trial-protocol skill in anthropics/healthcare notes that its output stays well within token limits by focusing on Sections 1-6 only, which come to approximately 1,500 lines. The foundation serves as the protocol's structural framework. Later phases, which the subskill's notes call Phases 2b and 2c, append to it, adding the intervention details and operational content that complete the protocol.